**Q: I've got several agents going in Claude Code. I assumed they could only talk within an agent team. Is that right?**

Messaging reaches further than that. Claude Code's built-in `SendMessage` tool delivers a message to three kinds of recipient. The first is a teammate on an agent team, the case you already know. The second is a subagent that Claude resumes, which it addresses by agent ID or by name. The third is another of your own Claude Code sessions. To see who is reachable, the `ListAgents` tool, which backs the `/list-agents` command, lists the agents and sessions that Claude can message with `SendMessage`. `ListAgents` appears only in sessions where cross-session messaging is enabled.